Adding together the spend or rate limits of every workspace in a Claude Platform organization can produce a total larger than the organization is allowed. That total grants nothing extra. Leaving a workspace's limits unset doesn't free it either, because unset workspace limits match the organization's. In both situations the constraint that remains in force is the set of organization-wide limits.